**Create Invite endpoint: `POST /v1/organizations/invites`**

Create Invite is the Claude API endpoint that invites a user to join an organization. It is called with `POST /v1/organizations/invites`, and the person being invited is identified by email address. The endpoint accepts an `anthropic-version` header, which is an optional string.

```bash
curl https://api.anthropic.com/v1/organizations/invites \
    -H 'Content-Type: application/json' \
    -H 'anthropic-version: 2026-10-21' \
    -H "Authorization: Bearer $ANTHROPIC_API_KEY" \
    -d '{
          "email": "user@example.com",
          "role": "user"
        }'
```